A platform engineer called Wei wrote an extension that tracks how often her team's deploy checklist is completed. Her company already gathers its monitoring data in one place, and she wants the extension's records to arrive there too.

In Claude Code, her extension is a mod, which is code in a plugin that adds behavior to the tool. Since version 2.1.333, any mod can send its own records to the user's OpenTelemetry collector, the service that receives telemetry data. The records arrive as:

```
claude_code.plugin_event
```

The ability is open to any mod, so Wei's checklist mod qualifies. To find her records, she looks in her OpenTelemetry collector's data for `claude_code.plugin_event`.